An infrastructure request form at a flooring distributor asks the developer of an internal stock-lookup assistant to mark each cloud resource as mandatory or nice to have. Two lines are open: a storage bucket and an encryption key.

For Enterprise Frontier Safeguards (EFS), which is in beta, on Claude Models on Google Cloud (Anthropic managed), the bucket is the mandatory one. The organization needs its own bucket to use EFS at all. The company's own encryption key, called a customer-managed key, goes in the optional column. If the workspace has none, it uses an Anthropic-managed key instead. Both resources are added in the Claude Console on the Data retention page (platform.claude.com/data-controls/retention), with **Organization** selected at the top.